Onboarding a new bakery to a wholesale ordering agent involves a C# program that saves the bakery's supplier login as a vault credential. The developer runs that program in the agent's `limited` cloud sandbox on Claude Managed Agents (beta, header `managed-agents-2026-04-01`) and sees 403 errors with two wordings.

Requests that create or update a vault or vault credential can fail with a message starting `Requests sent from a sandbox with restricted network access are not allowed to use this endpoint.` A vault credential request refused for what it sets in `Auth` (the C# and Go spelling of `auth`) gets a message starting `Requests sent from a sandbox with restricted network access are not allowed to set`. The Claude API returns both, so editing `AllowedHosts` changes nothing. The onboarding calls need to run outside the sandbox.